If a Shopify payout read fails because the connector's scopes leave out Shopify Payments, Claude is instructed to get the payout schedule from the business owner and build the model on that, without ever inferring a lag. Shopify is often a commerce business's largest inflow, so orders fetched with `list-orders`, together with payout timing, are enough by themselves for a forecast. Both points belong to cash-flow-snapshot, a skill in Anthropic's Small Business plugin.